**Planning a Compliance API rollout across a few different Claude accounts. Is the procedure the same everywhere?**

Only the first step is shared: you enable the Compliance API. What follows depends on the type of organization.

- A Claude Enterprise organization creates a Compliance Access Key in claude.ai.
- A standalone Claude Console organization on the Claude API creates a new Admin API key, which reaches the Activity Feed.
- A Claude Platform on AWS organization, or a Claude Models on Google Cloud (Anthropic managed) organization, is finished once the API is enabled. Neither creates either key type.

One group skips these steps entirely: linked Claude Console organizations that have accepted the Enterprise Frontier Safeguards and Enterprise Data Controls terms. Accepting those terms turns on the Compliance API.